**Claude Opus 4.8 on bedrock-runtime: can I get a token count first?**

*Upgrading from Opus 4.6, where counting works for us. Same deal on 4.8?*

No. On Amazon Bedrock (bedrock-runtime), token counting for the Messages API covers exactly four models: Claude Opus 4.6, Claude Opus 4.5, Claude Sonnet 4.6 and Claude Haiku 4.5. Claude Opus 4.8 is not among them. Token counting is the feature that estimates a message's input tokens before you send it, and on bedrock-runtime it goes through Amazon Bedrock's `CountTokens` API.

The four-model limit belongs to bedrock-runtime specifically. Amazon Bedrock, which is treated as a separate platform, supports token counting with all models, and so do Claude Platform on AWS and the Claude API.